Reference files and scripts are both bundled files in an Agent Skill, the directory format that packages expertise for Claude on Claude Platform, yet they use the context window differently. A reference file such as `REFERENCE.md` loads into context when Claude reads it, so its contents consume tokens from then on. A script such as `fill_form.py` is run through bash, and only its output enters context. Neither kind costs tokens before it is accessed.